**New to this: a row from `/v1/organizations/analytics/cost` has both `amount` and `list_amount`. Which one is our cost, and why does it look a hundred times too big?**

It looks large because both fields are in cents. On this beta Claude Platform endpoint they are decimal strings, so parse them as decimals and divide by 100 for dollars: an `amount` of `"1250.5"` is $12.505.

The two fields measure different things. `list_amount` is the list price. `amount` is the cost once discounts have been applied but before any credits are taken off. Use `amount` to track discounted spend, and `list_amount` when you want the undiscounted figure. Credits are not subtracted in `amount`, so it won't show what remains after them.